**Can I just pass my prompt string straight to `events.send`? Trying to get a Claude Managed Agents session with dynamic workflows to review a few hundred documents.**

A bare string isn't the shape. Claude Managed Agents (beta) takes the task as one event object inside the `events` list of `client.beta.sessions.events.send`. Its `type` is `user.message`, and its `content` is a list holding a text block with your request. That single event starts the work, and the agent can then start a workflow run, which handles jobs with many pieces such as hundreds of documents. Make the call once the event stream is already open. In Python:

```python
task = "Review each document and summarize the findings."
with client.beta.sessions.events.stream(session.id) as stream:
    client.beta.sessions.events.send(
        session.id,
        events=[{"type": "user.message", "content": [{"type": "text", "text": task}]}],
    )
    for event in stream:
        ...
```